Two, three or four cryptocurrencies can be placed next to each other in Claude and compared directly. The comparison looks at each coin's price, its market cap, its FDV (fully diluted valuation) and its performance. This feature, stated for 2–4 coins in a claude.com marketplace listing, comes from the CoinGecko connector for Claude.